**If Claude Code telemetry through the Claude apps gateway includes who the user is, does Anthropic see those emails?**

No. Identity attributes, like all OpenTelemetry data from Claude Code, go only to destinations your organization configures and never to Anthropic.

Here is what gets attached. In a session signed in to the gateway through `/login`, the CLI reads the authenticated user's identity from the JWT the gateway issued and stamps three attributes on each export: `user.id`, `user.email`, and `user.groups`. One gap to allow for in your dashboards is that events Claude Code logs before the developer signs in don't carry this identity.